**Q: I like tidy notes and was thinking of renaming the profile heading that the Small Business plugin saves to something like "About my shop". Surely that's harmless?**

It isn't harmless, because every other skill in Anthropic's Small Business plugin reads that section by heading match. The smb-onboard skill tells Claude to write the owner profile to the Cowork session memory directory under this exact heading:

```markdown
## Business context
```

Its checklist says, "Do not rename the heading or change the field names." The rest of your notes are meant to stay as they are: if a memory file already exists, Claude is told to append or update only the `## Business context` section and leave other content untouched.